**Enterpret integration for Claude: how many tools, and what are they called?**

Eight. Enterpret, which connects unified customer feedback to Claude, lists these tools on its Claude marketplace page:

- `get_organization_details`
- `get_graph_schema`
- `run_graph_query`
- `search_graph_values`
- `get_query_examples`
- `search_graph_fields`
- `find_user_quote`
- `resolve_taxonomy_scope`

Four of the names contain the word "graph": `get_graph_schema`, `run_graph_query`, `search_graph_values` and `search_graph_fields`. Enterpret unifies feedback from support tickets, sales call transcripts, app reviews, surveys and Slack in what it calls a customer context graph. The remaining four tools are `get_organization_details`, `get_query_examples`, `find_user_quote` and `resolve_taxonomy_scope`.